Two of the three permission problems that can fail a Common Room run need an admin, and one does not. A workspace admin has to allow an action category that is not allowed, and a seller who is denied permission has to get export permission from an admin. A disallowed sender is solved by choosing a different sender the seller may use. These pairings appear in the failure table that the contact-actions skill gives Claude, in the partner-built Common Room plugin in Anthropic's knowledge-work-plugins repository.